Analytics for a campsite finder count every block type that the Claude API returns. The app never asked Claude to run code, yet a type named `code_execution_tool_result` shows up in the chart. Its only tool is this one:

```json
{ "type": "web_search_20260318", "name": "web_search" }
```

The block is expected. It holds code execution output, and it is possible whenever another tool in the request lists code execution in its `allowed_callers`. Web search versions from `web_search_20260209` onward do so by default. On Claude 4.6 and later models, Fable and Mythos included, these versions also support dynamic filtering, where Claude writes and executes code to filter search results.

Any parser for such requests should accept the block type. It may contain an `encrypted_code_execution_result`, which has `encrypted_stdout` instead of `stdout`.